A support team lead has written careful instructions for Claude in a Claude Code plugin, and she now wants them picked up at the right moments. She asks which part of her file controls that. According to the skill-development skill in Anthropic's plugin-dev toolkit, the `name` and `description` in the YAML frontmatter of `SKILL.md` determine when Claude will use a skill. Both should therefore be specific about what the skill does and when to use it.

The guidance also advises the third person: "This skill should be used when..." instead of "Use this skill when...". The skill-development skill follows that form itself, with `name: skill-development` and a description that opens:

```
This skill should be used when the user wants to "create a skill", "add a skill to plugin", "write a new skill"
```

The lead would write her description in the same way.